**Too many requests, overload and server faults in Claude Managed Agents**

Backing off and retrying is the response when the service behind a Managed Agents endpoint (beta) is overloaded for a time; that condition shows up as status 529 with `overloaded_error`. A client that has sent too many requests should read the rate limit headers to learn when to try again, and it sees a 429 with `rate_limit_error`. A fault internal to the server is reported as a 500, and its error type is `api_error`.